Network administrator Hyun-woo is drawing a diagram of how traffic leaves the machines his developers use. A team has started running Claude Code cloud sessions, and he needs to know what sits between those sessions and the internet.

The answer depends on who hosts the cloud environment. In an Anthropic-hosted environment, outbound internet traffic from the session's VM passes through the security proxy, an HTTP/HTTPS network proxy that exists for security and abuse prevention. It provides protection against malicious requests, along with rate limiting and abuse prevention.

In a self-hosted environment, where sessions run on the organization's own runners, outbound traffic leaves through the organization's own network boundary instead. For those sessions, Hyun-woo draws the path through his own network.